`text` blocks in a structured outputs response from Claude Opus 5.6 are not equally usable. An earlier one can contain unfinished JSON, so the output is read from the final one. Inside the JSON, look values up by key: optional fields can appear in any order, and so can every field in the input of a strict tool. Developers on the Python or TypeScript SDK also need error handling around `client.messages.parse()`, which can raise a JSON error.